**Q: Worst case with Claude's API key exception for sensitive actions? We delete exposed keys fast, so I assume the risk is small.**

Fast deletion doesn't undo what the key already did. With **Allow API keys to perform sensitive actions** turned on in a Claude Console organization, whoever finds a leaked Console Admin API key could call the Admin API to invite themselves as an admin. Deleting the key afterward wouldn't remove them, so they would remain in your organization.

Without that setting, no type of API key can send invites or other sensitive actions. Those requests then need an access token with the `org:admin` scope, which is short-lived and so limits the harm of a leak. Keep the setting on only while a tool or job needs it.